**`model_rate_limited_error` and `model_overloaded_error` on a run's thread**

`model_rate_limited_error` and `model_overloaded_error` are types of `session.error` that can arrive on the stream of an individual workflow run thread in Claude Managed Agents (beta), when a model request is rate limited or the model is overloaded. Check `retry_status.type`: with `retrying`, the server is trying the request again and the thread keeps working; with `exhausted`, the thread has failed. The workflow, the agent-written program behind the run, may let that failure end the run with `program_error`. That error doesn't name the cause, which is found in the failed threads' events.